**Questions and answers: tools beyond Google Analytics in Windsor.ai for Web Analytics**

*Does the Windsor.ai for Web Analytics plugin for Claude work only with Google products?*

No. The summary in its Claude marketplace listing names Microsoft Clarity, Bing Webmaster Tools and Yandex Metrica alongside GA4 (Google Analytics 4), Search Console, Google Business Profile and PageSpeed.

*Which analytics platforms can the `product-analytics` skill read?*

It reads web and product analytics data through Windsor.ai from eight platforms: Microsoft Clarity, Matomo, Plausible, Piwik PRO, Yandex Metrica, Adobe Analytics, Amplitude and Mixpanel. The data includes visits, pageviews and sources.

*Where do keyword rankings and backlinks come from?*

The `seo-tools` skill reads rankings, keywords, backlinks and competitors from four SEO (search engine optimization) tools: Semrush, Ahrefs, SE Ranking and Serpstat.

*Which skill handles Bing and page speed?*

Both fall under `seo-tools`, which reads search performance from Bing Webmaster Tools as well as data from PageSpeed Insights.

*What handles a task that needs several of these tools in turn?*

The plugin includes `web-analytics-analyst`, a web analytics and SEO analyst for Windsor.ai. It is intended for multi-step work, and its range takes in the SEO and product analytics tools together with GA4, Search Console, Google Business Profile, Bing Webmaster Tools and PageSpeed Insights.